Devon uploaded the draft of his novel's first chapter to Claude and got detailed feedback. He wants his writing group to read that feedback, but he isn't ready to hand over the manuscript file. His plan is to start a new conversation with no upload and recreate the discussion.

He can share the original chat instead. When a Claude chat containing an attached file is shared, the file itself isn't included in the shared snapshot and remains private. The messages sent before sharing are included.

One exception applies to Team and Enterprise plans. There, members of the sharer's organization may be able to open the chat's files and continue the chat on their own, and those who continue it keep a copy of its files. If Devon shared from such a plan, he would need to expect that.